People talk about three times faster than they type, and prompts given aloud tend to carry more detail as a result. That is why Anthropic's Claude Code team does most of its coding by speaking. The Claude Code feature behind the habit is voice input, reached in the CLI by running `/voice` and holding the space bar. It is not on by default, and organizations can turn it off by policy.